**Setting up a code-review team in Claude Managed Agents, I planned to put the permission policy on the lead alone and be done. Is that how the pattern goes?**

The code-review pattern sets it on all three agents. In a multiagent session of Claude Managed Agents (beta), each thread takes its tools from its own agent's config. The engineering lead, the concurrency reviewer and the test writer therefore each put `"permission_policy": {"type": "auto"}` inside the `default_config` of their `agent_toolset_20260401` tool entry.

The lead's entry, as passed to `client.beta.agents.create` in the Python SDK, also uses `configs` to switch off `web_fetch` and `web_search`:

```python
tools=[{"type": "agent_toolset_20260401",
        "default_config": {"permission_policy": {"type": "auto"}},
        "configs": [{"name": n, "enabled": False} for n in ("web_fetch", "web_search")]}]
```

The reviewer and the test writer repeat the same policy beside the `enabled` flag in their own `default_config`.